An independent bookstore cooperative wants Claude to run sales queries from a script and rank the results itself. The developer's draft tool description says only "runs SQL", which tells Claude nothing about what comes back.

For programmatic tool calling on the Claude API, a tool called from code has four fields, and its description should state the output format:

```python
{
    "name": "query_database",
    "description": "Execute a SQL query against the sales database. Returns a list of rows as JSON objects.",
    "input_schema": {
        "type": "object",
        "properties": {
            "sql": {"type": "string", "description": "SQL query to execute"}
        },
        "required": ["sql"],
    },
    "allowed_callers": ["code_execution_20260120"],
}
```

When the description specifies JSON, a supported model such as Claude Opus 5.6 attempts to deserialize and process the result in code. The code execution tool, version `code_execution_20260120` or later, goes in the same `tools` list. `allowed_callers` guides Claude to call the tool only from code execution, but it is not a security boundary, so the client should still be ready for a direct `tool_use`.